Core Maintainer approval, following consensus in the Model Context Protocol (MCP) Governance Working Group, is the path for three kinds of change: revisions to the Code of Conduct's content, new docs under `docs/community/` that set no policy, and amendments to the working group's own charter. Broadening the group's scope likewise cannot happen without Core Maintainers approving it.